Rafael uses Claude Code from the desktop app and sometimes steers a session over Remote Control. He wants to switch a second-opinion model on and off there, but he has only seen colleagues choose one from a terminal menu.

The Claude Code `/advisor` command also works where there is no terminal picker: in non-interactive mode with `-p`, in the Agent SDK, in the desktop app, and over Remote Control. It controls the advisor, a second model that Claude consults during a task. On those surfaces Rafael passes an argument. This sets the advisor:

```
/advisor opus
```

This turns it off:

```
/advisor off
```

His main model has to support the advisor. The advisor tool is deprecated and turns off in January 2027, and Anthropic recommends a single strong model chosen with `/model`.